A note left by a departed contractor at a boat-charter company says only "old checklist upload: skill_abc123, probably unused." The developer now responsible for the booking agent wants to look at that one item and, if it is obsolete, get rid of it.

The identifier is a skill ID from Claude Platform's Skills API, which manages the custom skills (uploaded instruction packages) that Claude Managed Agents agents use. The path `/v1/skills/{id}` addresses a single skill and takes two methods. `GET` is Get Skill and fetches it; `DELETE` is Delete Skill and removes it.

```
GET    /v1/skills/skill_abc123
DELETE /v1/skills/skill_abc123
```

The URL is identical for both, so only the HTTP method separates an inspection from a removal. Agents refer to a custom skill by this same ID in their `skills` list, which tells the developer what to search for in the agent definitions first.